# Decision guide: when `shrink` in openshell-policy behaves unexpectedly

`shrink` is the part of the openshell-policy quickstart (anthropics/claude-quickstarts) that removes network grants that agent sessions in OpenShell sandboxes were not seen to use, producing a diff that a person merges. It relies on the records gathered by the audit collector, `agentpolicy collect-audit`.

**If `shrink` refuses a window,** look for an `audit_gap`. The collector records one when the gateway reports skipped lines, or when a stream cannot resume from its saved cursor because the gateway's buffer moved on or the gateway restarted. `shrink` rejects any window containing a gap. The collector itself keeps retrying while the gateway is not answering.

**If usage counts look high after an outage,** a lost cursor is a possible cause. The collector then replays whatever the gateway still buffers, so an event may be counted twice. This only overstates use.

**If requests under a rule are not counted,** check whether the rule has `protocol: rest`. Counts come from allowed Network Activity (4001) and HTTP Activity (4002) records, grouped by `firewall_rule.name`. Without `protocol: rest`, the connection line carries the rule's name and counts, and the request line carries none and is dropped.

**If a working rule shows zero use,** find out which process opens the connection. OpenShell lets children of a listed binary use a rule, but the collector accepts only binaries the rule lists. A `git` helper's connection is logged under the helper's path and dropped, so a rule lacking `protocol: rest` and used only that way appears unused.

**If a removed rule does not come back,** that is by design: `revoked.txt` keeps what `shrink` removes removed.

**If the change needed concerns the filesystem,** it goes into `base.yaml` with a new signature, because by OpenShell's design only network rules change mid-session.